**I switched `appendOfflineAccess` off for a managed MCP server in Claude Desktop on 3P, but the sign-in still requests `offline_access`. Is this a bug?**

No, that's the intended behavior. Browser sign-in adds `offline_access`, the scope that asks for a refresh token, when your identity provider lists it in `scopes_supported`. Setting `oauth.appendOfflineAccess` to Off doesn't prevent that. The only thing Off does is stop the app from asking Google for a refresh token.

Because the listed scope gets added anyway, the usual choice in a `managedMcpServers` entry is to leave the field unset, and it should be unset for Google. The On value is for the opposite situation, where you want `offline_access` requested although the app can't see that the provider supports it.